**We gate risky tool calls with `permission_mode` and `can_use_tool` in the Claude Agent SDK. What's the equivalent control in Claude Managed Agents?**

The equivalent is `permission_policy`, which is set per tool. It takes over from the Agent SDK's `permission_mode` and `can_use_tool` (in TypeScript, `permissionMode` and `canUseTool`) in Claude Managed Agents (beta, header `managed-agents-2026-04-01`). Java and PHP spell it `permissionPolicy`, and C# and Go spell it `PermissionPolicy`.

There are three values: `always_allow`, `always_ask` and `auto`. When a call pauses to wait for your approval, your client answers by sending a `user.tool_confirmation` event. To review every call to a built-in tool, choose `always_ask`. With `auto`, the server evaluates each call, and one that it judges safe runs without reaching your client.